A nested skill in Claude Code is a skill (a folder with a `SKILL.md` instruction file) kept in a subdirectory's own skills folder:

```text
<subdir>/.claude/skills/<skill-name>/SKILL.md
```

Sessions started in `<subdir>` or anywhere below it load the skill. A session started higher up can load it later, once Claude works on files in that subdirectory. That later loading doesn't happen while the sandbox is on, or until you restart after turning the sandbox off.